No slot is free for another signing authority, and the developer maintaining a ski resort's lift-status assistant wants one cleared. The inventory of what each deployment uses is finished.

With a Claude Enterprise MCP tunnel, which has a limit of two certificate authorities (CAs), the next move belongs to an Owner. They compare your in-use list with the CAs under **Certificates** that aren't revoked:

* **A CA missing from your list:** the Owner revokes it, provided no replacement is under way and the required tool call tests pass.
* **Each CA on your list:** revoke nothing.

To make room in the second case, remove a cluster or host whose CA no other install shares. If none fits, or the tunnel has one install, contact your Anthropic account team. For a research preview tunnel, these steps apply only on release 3.0.0 or later.